A Claude Code project is a conversation in which Claude coordinates parallel threads of work and reports back to you. Projects are in the cloud, and you can open one from the Claude app for iOS and Android. Choose a project when you have a stream of related work rather than a single task, and you want to see which threads have finished and which ones need you.